The Claude button and the status bar item in the Claude Code VS Code extension changed behavior in version 2.1.336. Using either one now goes back to the user's last session tab instead of opening another empty tab. One case differs: the button on a Claude tab starts a new session.